The Gmail connector is a listing in the Claude marketplace on claude.com that connects Gmail to Claude. Its listing sums up what it offers in one line: "Draft replies, summarize threads, & search your inbox". Once Gmail is connected, Claude can do each of those three jobs for the user. It can write drafts of replies, condense an email thread into a summary, and look through the user's inbox. The marketplace page carries an "Add to Claude" link for the connector.